Before launch, the product lead for a knitting-pattern assistant asks whether switching model or cloud would move its "remember my yarn stash" capability out of beta. The developer checks the options.

The capability rests on memory stores, which are offered through the Claude Managed Agents API and let an agent carry information such as user preferences across sessions. No switch changes their status. Memory stores are in beta on every model and on all four platforms that support them: the Claude API, Amazon Bedrock, Claude Platform on AWS, and Claude Models on Google Cloud (Anthropic managed).

What varies is the detail. Memory store requests use the `managed-agents-2026-04-01` beta header on Amazon Bedrock and `agent-memory-2026-07-22` on the other three. Sessions on self-hosted environments can't use stores on Claude Platform on AWS or Claude Models on Google Cloud (Anthropic managed).